Someone who contributes work to the Anthropic Terraform project keeps the same rights to use that work for any other purpose. That assurance appears in the opening paragraph of the project's Individual Contributor License Agreement (CLA) v2.2, in these words: "It does not change your rights to use your own Contributions for any other purpose." The same paragraph names those the agreement is meant to protect: the contributor, Anthropic, PBC, and the company's users.